**Here's my puzzle: I'm posting a new patient and a new observation in the same FHIR transaction, but the patient has no server ID yet. What does the observation point at?**

Give the new Patient a temporary `"fullUrl"` of the form `urn:uuid:...`, and let the other entry reference that value. The `fhir-developer` skill in Anthropic's Claude for Healthcare plugin demonstrates this in its transaction example. The Patient entry is identified this way:

```json
"fullUrl": "urn:uuid:patient-1"
```

The Observation created in the same transaction then uses that identifier as its subject:

```json
"subject": {"reference": "urn:uuid:patient-1"}
```

Both entries are POSTs in one Bundle of type `"transaction"`. In the example's success response, the Patient entry comes back with its server address, `https://fhir.example.org/Patient/123`, as its `"fullUrl"`.